Short nicknames for encryption keys are the norm at a furniture retailer, and its provisioning code passes them everywhere. A developer there is wiring default encryption on a new Amazon S3 bucket for the Claude workspace that drafts product descriptions, and reaches for the nickname as usual.

That would fail the connection check. The bucket is for customer-owned storage in Enterprise Frontier Safeguards (EFS, in beta), which holds a workspace's Sealed Safety Data in the customer's own account. Its default encryption has to name the KMS key by the key ARN. **Test setup**, in the Claude Console's **Connect storage** dialog, fails on each of the alternatives:

- an alias name
- an alias ARN
- a bare key ID

An alias ARN is easy to mistake for the right value, so the developer looks up the ARN of the key itself and passes that.